**Q: Why would a policy sweep bother reading triage results? Those aren't policy documents.**

Triage results can approve practices and impose conditions that the privacy policy doesn't yet reflect. The policy-monitor skill in the privacy-legal plugin (Anthropic's claude-for-legal repository) reads triage results with PIA REQUIRED or PROCEED outcomes, where PIA stands for Privacy Impact Assessment. From each, the sweep extracts what was approved and any conditions that imply a public commitment; the skill's example is "disclosure to affected parties required before launch". Two things get flagged: approved practices that the policy doesn't cover, and conditions that require policy language.